A logistics startup uses Claude to classify incoming shipment emails, and its evaluation dashboard shows several red rows. The habit on the team is to open the prompt file every time a check fails, whatever the check measures.

That habit skips a question worth asking first: can the prompt control this criterion? Anthropic's prompt engineering guide for Claude concentrates on success criteria that are controllable through prompt engineering. It also says that some success criteria and failing evals (evaluations, the tests run against those criteria) are better solved another way.

The team can sort its red rows before editing anything. Failures that the prompt can influence go to prompt work, using the techniques in the Claude docs page "Prompting best practices." For others, such as latency and cost, choosing a different model is sometimes the easier route to improvement.